**Cleaning up listeners and responding to aborts in `@anthropic-ai/sdk`**

Returning early on abort is listed as a common mistake in the CLAUDE.md of anthropic-sdk-typescript: a quiet return is reserved for async generators, and an async function is to call `signal.throwIfAborted()`. Cleanup matters as well. A signal that never aborts never triggers the automatic removal of its listener, so contributors remove abort listeners once the work is done, in addition to adding them with this option:

```ts
{ once: true }
```